Someone testing an Anthropic MCP tunnel without an MCP server of their own can use a sample one, which runs as the Docker Compose service `hello-mcp` and is routed under the subdomain `echo`. A user who already has a server exposes that instead and agrees on a route subdomain for it, `wiki` for example. The subdomain is the first part of the hostname `<subdomain>.<tunnel-domain>` at which Claude reaches the server. Claude is told to offer this choice in Step 6 of the `/create-docker-mcp-tunnel` command from the mcp-tunnels plugin.